# Maintenance checklist for Claude Platform tooling, December 9–10, 2026

Four parts of a typical Claude Platform setup deserve a check after these releases.

- [ ] **`ant` CLI, for Claude Managed Agents.** Custom tools gained permission policies, and API responses now report `always_allow` for any custom tool without one. Install the updated `ant` before you next run `ant apply`. This applies even if you have set no policies, since tools with no policy are the ones whose responses changed.

- [ ] **Client SDK, for async tools on the Messages API.** Async tools let an application deliver a slow tool's result later while Claude continues. Move to the latest version of the SDK to get the types. Code on the Claude API that selects a model can confirm support by reading `capabilities.async_tools.supported` for that model from the Models API.

- [ ] **Tracing pipeline, for Message Batches.** As the Claude API processes a batch, it emits `anthropic.messages.create` spans for the batch's requests, and a large batch can produce many. Under the Full content setting, those spans carry prompts and replies. A batch that shouldn't be traced this way needs a `traceparent` header with the sampled flag off on its create request.

- [ ] **Cost reports, for Claude Enterprise.** The Usage and Cost Analytics API can split usage and cost by claude.ai project and project tag, in beta for Claude Enterprise organizations with access to project tags. The tags, which classify usage and cost, can be managed through the Admin API, also in beta. It lists tag keys, adds values to a tag key's list, and sets tags on claude.ai projects.